Nothing in the compiler output ever asked for a `try` block or a `throws` clause, which surprised a volunteer writing a nightly Java job that has Claude caption bird sightings. The file and database code in the same job demands both everywhere.

That silence is deliberate: the Anthropic Java SDK does not use checked exceptions, the kind that Java forces a caller to catch or declare. They are widely considered a mistake in the language, and Kotlin omitted them for that reason. The SDK's objections are that checked exceptions:

- are verbose to handle,
- encourage error handling at a level of abstraction where nothing can be done about the error,
- are tedious to propagate, because of the function coloring problem,
- work poorly with lambdas, again because of function coloring.

Since the compiler won't prompt for it, the volunteer chooses where to catch failures, for example in the loop that can skip a sighting and continue.